"Can the new-hire bot send the Claude invitation too?" asks a manager at a solar-panel installer whose quoting assistant runs on Claude Platform on AWS. The developer checks what the Admin API allows there.

It can't be done through the Admin API on that platform. Claude Platform on AWS exposes only five groups of Admin API endpoints:

1. Workspaces, on `/v1/organizations/workspaces`
2. External keys for customer-managed encryption keys, on `/v1/organizations/external_keys`
3. Telemetry destinations
4. Compliance settings, on `/v1/organizations/compliance_settings`
5. Usage and Cost Analytics, in beta, on `/v1/organizations/analytics/usage` and `/v1/organizations/analytics/cost`

The endpoints for members, invites and API keys are absent from that list. The bot could create or archive a workspace for a new crew, using the platform's base URL and credentials, but inviting a person or deactivating a key is outside the available endpoints.